A team lead watching the budget worries that one colleague's use of the pricier, quicker replies in Slack will spread to every conversation in the channel and stay on indefinitely.

Fast mode in Claude Tag is contained. It covers only the thread where someone turned it on, and every new thread begins at standard speed. A fast thread also drops back to standard speed in three situations:

- Someone sends `@Claude !fast off`.
- Someone asks Claude to switch models in that thread.
- The thread's session gets replaced, as happens with a restart.

The last two can surprise people: after a model switch or a restart, the thread runs at standard speed, and `@Claude !fast` is the command that turns fast mode on.